**Q: Since upgrading from Claude Fable 5 to Claude Fable 5.1, one-line changes often turn into a rewrite of the whole file. Is it breaking my files, or just slower?**

Mostly it is a matter of cost and speed. Compared with Claude Fable 5, Claude Fable 5.1 is more inclined to write out a complete text file again where a targeted edit would do. The file you end up with is usually the same either way. A rewrite does consume more output tokens and take more time, except when the file is short or most of its content is changing. If that overhead bothers you, add an instruction to the system prompt or first user message asking for surgical edits.